**Four responses, still one reply in the conversation**

However many requests it takes Claude to finish, the conversation records a single turn. Say response 1 pauses with nothing complete: the message list is left alone. Response 2 completes a `thinking` block, so an assistant entry is appended at the end. Response 3 completes a `text` block and pauses, and that block goes into the entry already there before the fourth request is sent. This is how Resumable Messages, a Claude API beta, expects the turn's one `assistant` message to be built.